**Design note: setting up a 12-file refactor in Claude Code**

**Goal.** Restructure a set of UI components across twelve files with Claude Code, Anthropic's AI coding agent, and see the approach before anything is edited.

**Model.** The session uses Opus, the model Anthropic recommends for large-scale refactors, complex debugging, architecture decisions and high-stakes changes. Haiku was rejected for the main job. It is meant for quick questions, formatting, mechanical edits and rapid iteration where speed wins, and a 12-file refactor on Haiku is likely to need a re-do. The reverse mismatch matters too: Opus on something as small as a typo wastes compute, so leftover formatting is a job for Haiku.

**Context.** No file contents are pasted into the prompt. Typing `@` and then a path pulls a file straight into context, and the same syntax accepts a whole directory, which suits a change spread over many components:

```
refactor the components in @src/components to match @docs/design-system.md
```

When a path is uncertain, typing `@` and pressing Tab brings up autocomplete with every file in reach.

**Control.** Before describing the change, the developer presses Shift+Tab until "plan" appears. In plan mode, Claude sets out exactly what it intends to do before touching a file, and the developer approves the proposal before anything changes. Anthropic's Claude Code communications kit gives this advice to pilot users for their first multi-file change, describing it as the fastest way to calibrate how much to trust Claude.

**Order of steps.** Select Opus with `/model`, enter plan mode, send the prompt with its `@` references, read the plan, and then approve it.